The async tools feature of Claude Managed Agents has beta status on three platforms: the Claude API, Claude Models on Google Cloud (Anthropic managed), and Claude Platform on AWS. On each one, it's reached through the Managed Agents API, by setting `async_tools` to `{"type": "enabled"}` when the session is created. With the feature on, the agent can reply to messages and do other work during its tool calls. Model support isn't identical across the three platforms, so confirm that your model is supported on the platform you use.